**A shell script that juggles twenty assistants**

For a regional seed catalog, a developer wrote a shell script that launches one assistant per plant family, saves each answer to disk, and pastes the answers into a final prompt. Every new catalog edition means rewriting the script by hand.

Claude Managed Agents, in beta with the header `managed-agents-2026-04-01`, can hand that job to the agent. Three terms describe how. A *workflow* is a program that an agent writes to run many agents and combine what they return. A *workflow run* is one execution of that workflow. *Dynamic workflows* is the feature that lets the agent write workflows and start runs. The developer turns dynamic workflows on with the `workflows` setting in the agent's `multiagent` block and describes the catalog work. The agent then writes the coordinating program and starts a run.